**Q: What are the text-length and layout limits when the `k12-lesson-plan-creation` skill produces Word documents?**

On the Word path, where this skill from anthropics/k12-teacher-skills renders `lesson.json` block by block into Word files, a `paragraph` or `labeled` block is at most 3 sentences. Longer text gets split, bulleted or tabled. Section titles are heading blocks (`h2` or `h3`), not bold paragraphs.

Parallel variants, such as per-group supports, per-phase differentiation or tiered look-fors, go in one `table` block. The rows are phases or features, the columns are the variants, and each cell holds about 25 words or fewer.